For investigating a production issue with Claude using groundcover observability data, the Claude plugin marketplace on claude.com lists a dedicated plugin. It is described as working with authorized groundcover observability data, and it also covers composing advanced gcQL queries, meaning queries written for groundcover's read-only public query tools. The plugin that pairs production investigation with advanced gcQL composition is named groundcover.